**Hosted Managed Agents guides as an example library for self-hosting**

The hosted Managed Agents guides explain the API's core concepts and give examples per feature, and they apply to a self-hosted Claude Managed Agents server too. How you run an example depends on its kind. SDK and `ant` CLI examples reach your server from a terminal where `ANTHROPIC_BASE_URL` and `ANTHROPIC_API_KEY` are set. cURL examples name `https://api.anthropic.com`, which you replace with `$ANTHROPIC_BASE_URL` before running them. Some features also need a server setting first, or a change to the example.